**Why old logs show a 400 and new ones don't**

A QA engineer compares failures from an automation suite that runs Claude Code non-interactively. A test that submits a prompt of only tabs and newlines produced a 400 error on an older build machine, but gives a different message on an updated one.

The behavior changed at v2.1.229. Before that version, Claude Code sent the whitespace-only message to the API, which rejected the request with a 400 error. Claude Code now refuses such a prompt itself instead of sending it. With a prompt argument or piped stdin, `claude -p` exits with an error that begins `Error: Input contained only whitespace.` In a running `--input-format stream-json` or Agent SDK session, the turn ends with `Blank prompt — the message was only whitespace, so nothing was sent to the model.` She updates the test's expected output, and on any version the fix is visible text in the prompt.